**Delivery guarantees of the MCP Events extension**

The Events extension of the Model Context Protocol (SEP-3415, created 2026-10-05) makes no protocol-level guarantee of event ordering, exactly-once delivery or transactional consistency. It has no logical clocks, no sequence numbers and no ordering constraints across subscriptions. It offers two client-side aids instead. Cursors, which are opaque positions in the event stream, let a client pick up where it left off after a disconnect or a crash. The `eventId` on each event lets the client deduplicate within a subscription, for instance by discarding duplicates that arise during reconnection.